**Comparing a role's Slack channel count before and after a change**

Holders of a role-based access control (RBAC) role may configure a list of Slack channels via the delegated Claude-in-Slack channel-manage surface, and an org owner or admin sets or replaces that list. The Compliance API activity feed reports the size of the list on both sides of the write. The earlier total is `previous_channel_count` and the new total is `channel_count`. A list that grew from two channels to five would produce these values on a `ccr_role_channel_assignment_updated` activity:

```json
{
  "type": "ccr_role_channel_assignment_updated",
  "previous_channel_count": 2,
  "channel_count": 5
}
```